**Tracing where a Claude Tag channel setting comes from**

The Anthropic Terraform provider, which is public beta software and may have breaking changes, includes a data source named `anthropic_beta_claude_tag_slack_channels`. It lists the channels of one Slack workspace as `items`. Each item has a `settings` block with the values themselves and a read-only `sources` block that says which settings level each value comes from. A settings level is a place where a value can be set, such as the channel or its workspace.

The `sources` block has six members, one per setting: `enabled`, `environment_id`, `guest_policy`, `instructions`, `model` and `reply_mode`.

Two of them, `enabled` (whether Claude is on) and `environment_id` (where Claude's sessions run), show the common shape. Each has the same six read-only attributes for the level a value comes from: `default`, `slack_channel`, `slack_default`, `slack_grid_channel`, `slack_parent_channel` and `slack_workspace`. For both settings, the nearest level that sets the value decides it.

The `instructions` member has a different type. Instructions add up, with the text of every level that sets them joined together, so `items.sources.instructions` is an Attributes List while the other five members are single Attributes. The list names every level that contributes text, broadest first, in the order the text is joined. When no level contributes, the list is empty.

The `reply_mode` member has a narrower range. Only a channel stores a reply mode, and no level passes one on. `items.sources.reply_mode` names the channel when the channel stores a mode. With `include_inherited=true` and no stored mode, it is `default`.